**Q: I want to tweak the system prompt in the claude-quickstarts docker-memory demo. If I run `ant apply` a second time, I'll end up with a duplicate agent, won't I?**

No. Edit the agent's file, `agents/memory-demo.md`, run `ant apply` again, and it publishes a new version of the same agent. This works because `claude-lock.json`, the lockfile written by the first apply, remembers which resources your files became. You may notice that the claude-quickstarts repository ignores `claude-lock.json`. It does so because every reader creates their own resources. For a project of your own, the docker-memory README says to commit the file.